While preparing a new Amazon S3 bucket for his company's tutoring app, a developer notices a mismatch. He typed `eu-west-1` into the Claude Console, yet the header of the setup file that he downloaded mentions a different region. A colleague also offers an older copy of the file from a shared drive.

He is setting up customer-owned storage for Enterprise Frontier Safeguards (beta), which stores a workspace's Sealed Safety Data in a bucket in his own cloud account. The region entered in the **Connect storage** dialog is the one to follow: he creates every AWS resource in `eu-west-1`, whatever region the header names. A bucket's region can't be changed later.

The colleague's copy stays on the drive. For a new bucket, the only file to run is the one that the dialog gives, which creates the seven IAM roles that give Anthropic access to the bucket.